# Worked example: a Friday scan with curl and Claude Managed Agents

A team wants an agent to run a scan every Friday at 8:00 PM New York time with nobody starting it. Recurring work of this kind fits a scheduled deployment, a beta feature in which each cron firing creates a session on its own.

The request sends a JSON body to `/v1/deployments` with four headers:

```bash
curl -fsSL https://api.anthropic.com/v1/deployments \
  -H "x-api-key: $ANTHROPIC_API_KEY" \
  -H "anthropic-version: 2026-10-21" \
  -H "anthropic-beta: managed-agents-2026-04-01" \
  -H "content-type: application/json" \
  -d @- <<EOF
{
  "name": "Weekly compliance scan",
  "agent": "$AGENT_ID",
  "environment_id": "$ENVIRONMENT_ID",
  "async_tools": {"type": "enabled"},
  "initial_events": [
    {"type": "user.message", "content": [{"type": "text", "text": "Run the weekly compliance scan."}]}
  ],
  "schedule": {
    "type": "cron",
    "expression": "0 20 * * 5",
    "timezone": "America/New_York"
  }
}
EOF
```

In `schedule`, the cron `expression` sets the cadence, down to the minute and no finer, and `timezone` holds an IANA name. The body enables `async_tools` because this is a new deployment, where the setting is recommended. Every run's session gets async tools as a result, and a client answers calls differently with them.

The response is the deployment object:

```json
{
  "id": "depl_01xyz",
  "status": "active",
  "paused_reason": null,
  "schedule": {
    "type": "cron",
    "expression": "0 20 * * 5",
    "timezone": "America/New_York",
    "last_run_at": null,
    "upcoming_runs_at": ["2026-05-09T00:00:00Z", "2026-05-16T00:00:00Z", "2026-05-23T00:00:00Z"]
  }
}
```

The `depl_` prefix marks the ID as a deployment's. The field to inspect is `schedule.upcoming_runs_at`, which lists the next fire times. Here they are seven days apart, and midnight UTC on those Saturdays is 8:00 PM Friday in New York, so the schedule means what the team intended.